**Hiring review and termination review settings**

Hiring review and termination review are two groups in the practice profile of Anthropic's employment-legal plugin, from the repository anthropics/claude-for-legal. Hiring review holds the offer letter template, the posture on restrictive covenants, the background check vendor and the standard at-will language. Termination review holds the severance framework, release language, final pay timing rules for each state, and high-risk flags. A user edits either group through `/employment-legal:customize`.